Claude Desktop, when freshly installed, connects to claude.ai. An agency that uses Claude for Government changes this by giving each device a setting, the bootstrap address, which tells the app where Claude for Government can be reached. The setting is named `bootstrapUrl`, and every device needs it. On managed devices, the configuration profile that carries the address does a second job: it hides the claude.ai sign-in option from the user.